# **Disconnect** for a plugin's MCP server

**Disconnect** ends a sign-in to a plugin's remote MCP server that a user made outside Code in Claude Desktop on 3P. It appears on the server's page, which the user reaches through **Plugins**. Clicking it makes Claude Desktop delete the sign-in from the device. The app also revokes the sign-in at the authorization server, provided that server supports revocation.